**Which status codes should my logs flag for restricted sandbox calls?**

*I'm adding alerts for our Managed Agents fleet. If the Claude API rejects a call from a limited sandbox, is it always a 403?*

Watch for three codes. In Claude Managed Agents (beta, header `managed-agents-2026-04-01`), a Claude API call rejected under the restrictions on cloud sandboxes with `limited` networking returns a 400, 403, or 404 error. An alert on 403 alone would miss some rejections. One concrete case is a Messages API call made from the sandbox with a key that another Claude organization owns. It returns 403 with this message:

```text
Access restricted by network policy. Contact IT Administrator.
```

Other restricted calls can carry other messages, so don't rely on that string as the only match.